**The tool use system prompt**

The tool use system prompt is a special prompt that the Claude API constructs when a request includes `tools`. It instructs the model to use those tools and supplies context for them to operate properly. Its template is:

```text
In this environment you have access to a set of tools you can use to answer the user's question.
{{ FORMATTING INSTRUCTIONS }}
String and scalar parameters should be specified as is, while lists and objects should use JSON format. Note that spaces for string values are not stripped. The output is not expected to be valid XML and is parsed with regular expressions.
Here are the functions available in JSONSchema format:
{{ TOOL DEFINITIONS IN JSON SCHEMA }}
{{ USER SYSTEM PROMPT }}
{{ TOOL CONFIGURATION }}
```